**My automation runs each command in a fresh shell, and `ant` keeps talking to Anthropic's hosted service instead of my self-hosted Claude Managed Agents server. Why?**

The `ant` CLI finds your server through two environment variables, `ANTHROPIC_BASE_URL` and `ANTHROPIC_API_KEY`. Without them, it calls the hosted service. For the Docker Compose stack, set them from the directory that holds `.env`:

```bash
export ANTHROPIC_BASE_URL=http://127.0.0.1:8400
export ANTHROPIC_API_KEY=$(grep '^CMA_SERVER__API_KEY=' .env | cut -d= -f2)
```

Here `ANTHROPIC_API_KEY` takes the server API key from `.env`, not your Claude API key. Since your shell forgets variables between commands, exporting them once won't last. Set both again in every `ant` command.